**Decision guide: is Claude Max the plan to sign up for?**

Three questions settle whether and how to take out a Claude Max subscription.

**Who is the subscription for?** Max is a paid plan aimed at individual consumers. A person buying Claude for their own use is in the right place. Someone acting for an organization that wants a whole team to work with Claude should turn to the Team and Enterprise plans, which cover that case.

**Which usage tier?** Max is sold at two tiers, 5x and 20x. The choice is part of the purchase itself: nobody reaches the confirmation step without selecting one, whether signing up fresh or upgrading an existing account.

**What happens after the first billing period?** By default, a Max subscription renews on its own when each billing period ends, so access to Max features continues without a gap. This default does not lock anyone in, because the paid plan can be canceled at any time.

Consider two people with no Claude account yet. A freelance translator wants Claude for her own work. She visits claude.ai, creates an account, selects the Max plan option during onboarding, chooses 5x or 20x, enters her payment information and confirms the subscription. From then on her plan renews automatically until she decides to cancel it. An office manager at a design agency, by contrast, has been asked to set up Claude for his colleagues. He is part of an organization looking to use Claude as a team, so the Team and Enterprise plans are what he should be comparing.